**Q: In the commerce-agents merchant agent, limits like the price cap are checked once at staging, and after that a staged change is clear to apply, right?**

They are checked twice. In anthropics/commerce-agents, `check_guardrails` (`merchant_agent/changes.py`) runs when a change is staged, in `ChangeLedger.stage` or your backend's equivalent. It runs again in `check_apply_change` (`merchant_agent/gates.py`), under the config in force at apply time. The limits live in `merchant_agent/config.py`:

- `max_items_per_change`
- `max_price_delta_pct`
- `max_promotion_discount_pct`
- `max_restock_quantity`
- `max_campaign_budget`
- `max_listing_field_chars`

Their defaults are demonstration values. Because the second check reads the config current at apply time, a change staged earlier is tested against whichever limits hold when it is applied.